# Troubleshooting Workspace limits in the Claude Console

Workspaces divide a Claude Console organization's API resources by use case, and a Workspace can have rate limits and a spend limit. These entries cover common surprises.

**"The Workspace has no rate limits set, but requests are still limited."**
Anthropic evaluates every applicable limiter for every request, at the Workspace level and at the Organization level. Leaving Workspace limits unset does not remove the Organization limits.

**"I set a Workspace rate limit and want the organization value back."**
Open the Rate limits page at platform.claude.com/usage/limits and select the Workspace from the dropdown menu. Select the model, leave all fields blank in the Edit workspace rate limits modal, and click "Save." The same page is where limits are set in the first place, by clicking "Edit" for each model tier and limit type.

**"I can't set the Workspace spend limit I want."**
A Workspace spend limit has to be lower than the organization's limit. If none is set, the Workspace defaults to the organization's limit. To change it, select the Workspace at platform.claude.com/settings/workspaces, click "Spend limits" in the panel that opens, and choose "Change limit" under Monthly limit.

**"I can't set a spend limit for the default Workspace."**
The default Workspace cannot have a spend limit. It also can't be renamed, recolored, archived, or deleted. You manage it from platform.claude.com/settings/keys by selecting "Default" in the Workspace dropdown menu.